**Why a caching bill dropped while write costs stayed flat**

A developer comparing costs before and after October 7, 2026 could find that reading from the prompt cache cost half as much, with no movement in cache writes or any other price. A million cached tokens that had cost $0.20 USD to read cost $0.10 USD afterward, a shift from 0.1x to 0.05x of the base input price. The model that received this reduction was Claude Sonnet 5.5. No single cache read figure holds across models, so check the rate for each model separately.